A grant-writing nonprofit has an agent draft proposals, and each draft is checked against a stated goal. Their developer, Sam, emails the director after the first check finishes, and the agent sometimes turns out to have another round of checking ahead.

Managed Agents on the Claude API (beta) calls each check an outcome evaluation cycle. In the session event stream, `span.outcome_evaluation_start` marks the beginning of a cycle, and `span.outcome_evaluation_end` marks its completion and carries the verdict and aggregate token usage.

The verdict tells Sam whether to wait. `needs_revision` means that another evaluation cycle follows. The verdicts `satisfied`, `max_iterations_reached`, `failed` and `interrupted` are terminal, and no further evaluation cycles follow them. Sam should hold the email on `needs_revision` and send it on a terminal verdict, naming which of the four it was.